`/claude-api managed-agents-onboard`, with nothing after it, starts an onboarding interview for building an agent on Claude Managed Agents, Anthropic's hosted agent service.

```
/claude-api managed-agents-onboard
```

The interview opens with one prompt asking what the agent should do and what kicks it off. It then proposes an agent config drafted from the answer, moves to the environment (the sandbox), and finishes with a live test session.